**Brandfetch (Claude marketplace plugin)**

Brandfetch is a plugin listed in the Claude marketplace at claude.com/marketplace/plugins/brandfetch. Its tagline reads "Make everything Claude creates on-brand". The listing expands this into a stated purpose, which is to make what Claude creates both look and sound on-brand. In the listing's terms, that means output grounded in how a company actually looks and talks. The page offers an "Add to Claude" link for the plugin.